If employees feel afraid to say that they used Claude or any other AI on a deliverable, their workplace is unlikely to be one where AI-driven transformation can happen. Organizations that want to become fluent with AI depend on openness about how it is used. A concrete form of that openness is a written disclosure of AI's role combined with the author's accountability for the output, which is termed an AI diligence statement.